**Q: Zoom OAuth seems to have two URLs and I keep confusing them. Which one gives me the token?**

Token exchange goes to `https://zoom.us/oauth/token`. The other URL, `https://zoom.us/oauth/authorize`, is for the user consent step. That is the guidance of the Zoom plugin's team-chat API Selection Guide, which flags "OAuth token endpoint is `/oauth/token`" as a misconception and gives the full URL instead. In the user OAuth flow for the Zoom Team Chat API, the app first redirects the user to the consent page:

```javascript
const authUrl = `https://zoom.us/oauth/authorize?response_type=code&client_id=${CLIENT_ID}&redirect_uri=${REDIRECT_URI}`;
```

It then exchanges the authorization code for an access token. The Zoom Chatbot API involves no user login, and its example posts `grant_type=client_credentials` straight to `https://zoom.us/oauth/token`.